**Q: Can I make every new Claude Code conversation in VS Code start in plan mode?**

Yes. Set `claudeCode.initialPermissionMode` to `plan`. This Claude Code VS Code extension setting has no default value and picks the permission mode, which governs when Claude asks for approval, for new conversations. It accepts:

- `default` or its alias `manual`, both of which select **Manual** mode
- `plan`
- `acceptEdits`
- `bypassPermissions`

The last value needs `claudeCode.allowDangerouslySkipPermissions` turned on, and that setting is meant only for sandboxes with no internet access. On extension v2.1.225 or later, put the value in your user settings, because workspace values are ignored. In a WSL, SSH, or dev container window, use VS Code's remote settings.